**Q: What does the bug-finding agent in the Claude Cookbooks `pr_review_crew` recipe work with? Just the diff?**

It works with two copies of the code. In the `pr_review_crew` recipe, titled "Unblocking code review with the Claude Agent SDK", there is one bug hunting agent, and it has both the pull request's code and the code from before the pull request. It runs the same input on each of them. That hunt is the first of the recipe's three steps. Afterward a fresh agent proves each bug with a failing test, and a patcher fixes the bugs that have been proven.